**Glossary: geographic controls on Claude Platform**

**Geo.** A geography that Claude Platform data residency lets you choose. Two independent settings use the term: inference geo and workspace geo.

**Inference geo.** The place where model inference runs for a request. Only two values exist at present: `"us"` (US-based infrastructure only) and `"global"` (any available geography). The `inference_geo` parameter works on Claude 4.6 and later models.

**`allowed_inference_geos` and `default_inference_geo`.** Workspace settings in the Claude Console that apply a geo policy to every API key in the workspace. The first lists the geos that requests may use, and the second supplies the geo when a request omits `inference_geo`. Together with the per-request parameter, they took the place of the legacy organization-level US-only opt-out.

**Workspace geo.** The place where data is stored at rest and where endpoint processing, such as image transcoding and code execution, occurs. The sole value today is `"us"`. It is fixed at creation, so setting it means making a new workspace: open `platform.claude.com/settings/workspaces`, click **Create workspace** to reach `platform.claude.com/settings/workspaces/new`, type a name, confirm the **Workspace geo** field, and click **Create workspace**.

**Effective workspace geo.** The value in force for Claude Managed Agents on Claude Platform on AWS, where workspace geo is not configurable. Sessions there run with `"us"`.

**Missing Workspace geo field.** The expected view on Claude Models on Google Cloud (Anthropic managed). Workspace geo can't be configured there either: every workspace uses `"us"`, and the Claude Console omits the field.

**Shared rate limits.** A current limitation of data residency. Rate limits span all geos, so `"us"` traffic and `"global"` traffic draw on the same limits.